**Q: I'm new to OAuth and keep seeing "mix-up attack" in discussions about MCP authorization. What is it, and is it a real concern or just theory?**

An OAuth mix-up attack happens when an attacker gets a client to associate an authorization response with the wrong authorization server. The possible results are leaked tokens or privilege escalation. SEP-2468, a Model Context Protocol (MCP) proposal created on 2026-03-25, calls this a realistic threat for MCP. The reason is where MCP runs: more and more often in settings where multiple authorization servers, identity providers and intermediaries coexist. SEP-2468's countermeasure is an issuer (`iss`) parameter in authorization responses that binds each response to the correct authorization server, so the client can reject one from an unexpected issuer.